**Q: I found `POST /zoomapp/deeplink` in the Zoom docs. That's the only way to generate a deeplink in the Marketplace API, isn't it?**

No, the Zoom Marketplace API has two deeplink endpoints. The one you found, `POST /zoomapp/deeplink`, generates an app deeplink. Its operation ID is `generateAppDeeplink`, and it is the only operation under the Apps tag. The other is `POST /marketplace/apps/{appId}/deeplink`, which generates a Zoom App deeplink, has the operation ID `GenerateZoomAppDeeplink`, and sits under the App tag. That second endpoint takes an app ID in its path, while `/zoomapp/deeplink` has no path parameter. Both are listed in the Zoom plugin's Marketplace reference in Anthropic's knowledge-work-plugins repository.